Gateway device-code sign-in on third-party (3P) deployments changed what it displays in Claude Desktop v1.37937.0 (2026-08-25). It began to show the email of the signed-in account in place of the computer's login name. The email is shown on the condition that the gateway returns one.